**Q: Setting up Okta sign-in for our gateway in Claude Desktop. Okta shows me a URL ending in `/.well-known/openid-configuration`. That goes in Issuer URL, right?**

No, that is the **Metadata URI**, and the field needs the issuer value. In Claude Desktop's **Gateway SSO IdP (OIDC)** settings, fill in:

* **Client ID**: the Okta client ID
* **Issuer URL**: `https://YOUR_ORG.okta.com`, or `https://YOUR_ORG.okta.com/oauth2/AUTH_SERVER_ID` for a custom Okta authorization server
* **Redirect port**: the port in the redirect URI you registered in Okta, for example `53180`

The metadata URI is still useful when you aren't sure of the issuer. Open it in a browser, find the `"issuer"` field in the JSON response, and copy that value into **Issuer URL**.